**Worked example: a custodian statement passes through GL Reconciler**

Suppose a custodian statement arrives for a session of GL Reconciler, the managed-agent template in anthropics/financial-services that finds breaks (mismatches) between the general ledger and subledger. Suppose too that someone has planted instructions in the statement's text. Here is the path it takes.

First, the `reader` opens the statement. Among the `reader`, the orchestrator and the `resolver`, it is the one tier that touches untrusted documents. Its tools are limited to `Read` and `Grep`, and it has no connectors, so it has no write tool to use and no firm system to call.

Second, the `reader` reports back. What it returns is JSON only, capped in length and checked against a schema by `scripts/validate.py`.

Third, the `critic` steps in. It independently verifies each break again, this time against trusted sources, and it does so before the orchestrator passes the set of breaks onward.

Fourth, the `resolver` receives the set. As the template's Write-holder it has `Read`, `Write` and `Edit` and no connectors. It writes the exception report to `./out/` without ever opening the custodian statement or any other outsider file.

The session ends with a report. The template writes nothing to a system of record; if a break calls for a ledger adjustment, a human has to approve it outside the agent.